When someone keeps using Claude after seeing the "Approaching 5-hour limit." warning and then reaches their plan's limit for the five-hour session, further use is blocked and Claude states when access returns. The blocking error that carries this information reads "5-hour limit reached - resets [time]," with [time] showing the reset. The wording differs for paid members who have access to usage credits and have enabled them in Usage settings.